`listSubkeys` is an optional method on a Claude Agent SDK `SessionStore`, the adapter that mirrors session transcripts to your own backend. The SDK calls it during resume in order to discover the session's subagent transcripts. A store without this method still supports resume, but only the main transcript is restored. In TypeScript it takes the project key and session ID and resolves with an array of strings:

```typescript
listSubkeys?(key: {
  projectKey: string;
  sessionId: string;
}): Promise<string[]>;
```